Before approving Claude Code for a hardware startup, the CTO asks two things: will the firmware source that developers share end up training a model, and who decides how long data is kept?

On Team, Enterprise, Claude API and cloud provider plans, Anthropic doesn't train models on the organization's code or prompts. The startup's planned Team subscription is one of those plans, so the first concern is settled.

The second answer depends on the API provider, the service through which Claude Code connects to Claude. The options are Claude for Teams or Enterprise, Claude Console, Amazon Bedrock, Google Cloud's Agent Platform and Microsoft Foundry. Whichever one the CTO picks determines the retention and compliance posture, so retention belongs in the provider decision and should be reviewed for the provider chosen.